Some change can't be avoided in a long-running grant-writing agent, and it will break the prompt cache. The developer plans to attach it to the request that triggers compaction, reasoning that the history is about to shrink anyway. (Compaction stops a long loop from carrying its whole history forward.)

One request later is the cheaper moment. The triggering request still carries the entire conversation, so the change makes the Claude API write all of it to the cache again. In Anthropic's measurement on an earlier Claude model, changing at the trigger cost nearly as much as changing mid-session, while the first request after the compaction cost the least.

One exception matters: on models that run the prefix check, an edit to the system prompt or `tools` can get a 400 error even at that break. Those changes go in `messages` instead, where the platform supports it.